An 8-minute token from an authorization server connected to Claude Tag's federated agent access stays in use for 4 minutes, because tokens under 10 minutes are kept for half their lifetime. Longer ones, up to a day, are kept until roughly five minutes of life remain. Caching of this kind happens only when the lifetime falls between 5 minutes and 1 day, and it could change. The value that decides it is the token's `expires_in`.